**Design note: a support runbook for teams on mixed Claude Code versions**

Our runbook sorts Claude Code failures by where they start, and it records the version because the wording has changed between releases.

**Start with the network path.** Most network and connection errors mean that a request didn't arrive, or that something between Claude Code and the API altered the returning response. We look first at the local network, proxy and firewall, and at the network policy of the cloud environment where one is involved.

**Match on both wording and code.** Before v2.1.227, every coded connection failure read `Unable to connect to API` plus the code, such as `Unable to connect to API (ECONNREFUSED)`. Later versions use that form for codes they don't recognize. One message can also map to several codes: `ConnectionRefused` and `ECONNREFUSED` both appear with `Connection refused`, while `ENOTFOUND` and `FailedToOpenSocket` both appear with `Can't reach the API server`.

**Verify tool search on LLM gateways.** For users whose `ANTHROPIC_BASE_URL` points at an LLM gateway, a `Connection dropped` on every request triggers a check that the gateway and its upstream accept tool search fields. Claude Code's default requests include `defer_loading` tool fields, `tool_reference` blocks and the enabling `anthropic-beta` header. Before v2.1.304, tool search behind a gateway was off until someone turned it on with `ENABLE_TOOL_SEARCH`.

**Route 403s on the Claude apps gateway to its administrator.** For users signed in through that gateway, `Gateway refused the request` reports a 403. If a gateway access control rule caused it, the audit log holds the 403 and its reason. An upstream's authorization denial passes through the gateway instead.